Installing a forked or customized app bundle that is not in the local clone onto an M5Stack device calls for an explicit override of the bundle path. PowerShell users write `$env:M5_BUDDY_DIR="C:\path\to\buddy\device"`, and Unix users write `export M5_BUDDY_DIR=/path/to/buddy/device`. Ordinary installs do not need this step; the m5-onboard skill in the cwc-makers plugin says to set the `M5_BUDDY_DIR` variable only for this uncommon situation of a bundle outside the clone.